**Research Desk workshop: what a participant ends up with**

The Research Desk workshop, a Claude Managed Agents exercise in Anthropic's anthropics/cwc-workshops repository, promises four working pieces by the end. The first is a head of research, an agent that takes portfolio questions. The second is a pool of filing analysts that the head dispatches on demand. The third is a memory store that accumulates the desk's knowledge across runs, and the fourth is a weekly memo that writes itself.